**Q: Our company is on a Claude Team plan. A few of us use voice mode a lot and would happily donate recordings to make it better. Where do we sign up?**

You can't on that plan. Sharing voice recordings with Anthropic isn't available on Team or Enterprise plans, and organizations with zero data retention (ZDR) are excluded as well.

The plans that offer it are Free, Pro, Max, and Ultra, where it applies to both voice mode conversations and dictated prompts. On those plans, sharing currently works only in Claude for iOS and Android, and it remains off until the user opts in.